A support engineer types a ticket number into her team's meaning-based report search. The first hit is right, but the second concerns budgets, and the engineering write-up that she needs is lower down.

Claude Academy's course Building with the Claude API meets the same symptom in its RAG (retrieval-augmented generation) pipeline. For the query "what happened with INC-2023-Q4-011?", vector-only search put the cybersecurity incident (Section 10) first, but financial analysis (Section 3) second instead of the more relevant software engineering chunk. The hybrid `Retriever`, which merges vector and BM25 lexical results by reciprocal rank fusion, returned Section 10 (Cybersecurity Analysis) first, Section 2 (Software Engineering) second and Section 5 (Legal Developments) third. Combining semantic and lexical search can overcome the limits of either used alone. Her team's fix is to add a BM25 index beside the vector index and query both through a `Retriever`.